**Q: My Python script using `claude-agent-sdk` sometimes can't reach Claude Code at all. Is there a specific exception for that, or do I have to catch everything?**

There is a specific one. The Python Agent SDK raises `CLIConnectionError` when the connection to Claude Code fails. It subclasses `ClaudeSDKError`, the base exception for all SDK errors, so you can handle connection trouble first and let a broader handler take the rest. `CLINotFoundError`, raised when the Claude Code CLI is not installed or not found, is a subclass of `CLIConnectionError`, so the same handler catches that case too.

```python
# inside an async function
try:
    async for message in query(prompt="Create a Python web server"):
        print(message)
except CLIConnectionError as e:
    print("Could not connect to Claude Code:", e)
except ClaudeSDKError as e:
    print("Other SDK error:", e)
```